**Briefing: scope and limits of the Zoom plugin's meeting-app skill**

*What it is.* The partner-built Zoom plugin for Claude, kept in the GitHub repository anthropics/knowledge-work-plugins, includes a skill named `build-zoom-meeting-app`, invoked as the slash workflow `/build-zoom-meeting-app`. Its job is to build or embed a Zoom meeting flow.

*When it applies.* The skill suits a team that is implementing joins with Zoom's Meeting SDK, embedding meetings on web or mobile, building meeting lifecycle flows, or choosing between the Meeting SDK and Zoom's Video SDK.

*What it covers.* Five areas are in scope:

- Meeting SDK selection and platform routing
- Join/auth implementation planning
- Meeting creation plus join flow design
- Web vs native platform considerations
- Meeting SDK vs Video SDK boundary decisions

*Where the REST API fits.* The skill gives Zoom's REST API a restricted role. Claude is told to bring it in only when the project involves creating meetings, managing resources or reporting. This limit bears directly on the third area above, where meeting creation and the join flow are designed together. Creation is a listed reason for the REST API, but the skill treats it as a common mistake to mix resource-management APIs into the core join flow when there is no reason to do so.

*Where platform constraints fit.* Two of the five areas concern platforms: routing to the right one, and weighing web against native. The skill pairs them with a warning about timing. Leaving platform-specific SDK constraints unexamined until too late is another of the common mistakes that it names for Zoom meeting integrations.